A tutoring app's operations lead learns that a cleanup script cut Anthropic off from the company's Amazon S3 bucket overnight. Students are still getting answers, so she wonders whether the repair can wait until next week.

It can't. The bucket is customer-owned storage for Enterprise Frontier Safeguards (EFS), a beta feature of Claude Platform, and it holds the workspace's Sealed Safety Data. While Anthropic can't write to such a bucket, requests keep working only during a grace period of up to 24 hours. Once the grace period ends, Anthropic might refuse requests to the workspace, which would stop the tutoring sessions. Successful responses are therefore no evidence that the bucket is healthy. She should restore the bucket or its IAM roles as soon as she can.